**Is there a worked example of using Claude to compare our product's UX with competitors'?**

*I've been asked to review how three rival apps handle onboarding and checkout. I'd rather follow an existing recipe than start from a blank chat. Does Anthropic have one?*

Yes. Claude Academy has a design use case called "Competitive teardown and heuristic audit," built for Claude Cowork and listed at about 10 minutes. It produces a teardown of competitor flows in which each screen is scored against usability heuristics. The scores are backed by evidence: you supply files such as competitor screenshots and your rubric, and each score points back to a frame among them.